**The cap that ignored a parts catalog**

Plumbers send supplier links to an ordering assistant whose developer capped page size with `max_content_tokens` on Claude's web fetch tool. Long webpages get shortened as planned. A link to a thick PDF catalog fails instead of being trimmed.

`max_content_tokens` covers text content, not binary content such as PDFs, so changing the value does nothing here. PDFs are governed by the PDF page and size limits of the request. When a fetched PDF would push the request past them, the Claude API returns a 200 response whose fetch result is an error:

```json
{
  "type": "web_fetch_tool_result",
  "tool_use_id": "srvtoolu_a93jad",
  "content": {
    "type": "web_fetch_tool_result_error",
    "error_code": "content_too_large"
  }
}
```

PDFs and images already in the conversation count toward those limits, so removing them can let the catalog load.